`mcpFileUploadsEnabled` and `mcpFileDownloadsEnabled` are boolean managed configuration keys in Claude Desktop. The first allows file uploads to managed MCP (Model Context Protocol) servers, and the second allows file downloads from them. Both were added in v19.28495.1 (2026-12-15), an entry that also covered 19.28495.0. Those names are the MDM keys for plist or registry deployment. The JSON for local-file or bootstrap remote configuration uses shorter names under `mcp`, shown here with both set to `true`:

```json
{
  "mcp": {
    "fileUploadsEnabled": true,
    "fileDownloadsEnabled": true
  }
}
```